Halfway through the setup questions, a new head of compliance hesitates, afraid that an imperfect answer now will lock in poor results later. The cold-start-interview skill of the regulatory-legal plugin, in Anthropic's claude-for-legal repository, closes by saying that the practice profile, the saved record of her answers, gets better with use. When a skill's output feels off, that is usually a position to tune, and the output will say which one.

She can change a position by asking in plain words, such as "update my playbook to prefer X" or "change my escalation threshold to Y", and the relevant skill will write the change. The skill's own claim about the timeline is: "Ten minutes of setup gets you a working profile. A month of use gets you one that reads like you wrote it yourself."